**`plugin_id_hash` and `enabled_via` in OpenTelemetry plugin events**

`plugin_id_hash` and `enabled_via` are fields in Claude Code's OpenTelemetry plugin events. Version 2.1.246 changed their values for plugins synced from claude.ai. `plugin_id_hash` now reflects the plugin's real marketplace, and `enabled_via` has the value `admin-install` when the plugin was installed by an admin.